A tester at an events company files a puzzling bug. In one Zoom meeting opened inside the company's Android app, automatic summaries are reported as available. In another meeting, on the same build, they are not.

This may be expected behavior. The Zoom plugin's meeting-sdk reference on AI Companion (anthropics/knowledge-work-plugins) calls these features settings-dependent: in the Zoom Meeting SDK, which AI Companion features are available depends on the account settings and the meeting settings. Smart Summary, the feature that auto-generates a meeting summary, can therefore differ between meetings without any change in the code.

The tester should compare the account and meeting settings first. The app should ask its `InMeetingAICompanionController` what is available and check again when the features change:

```java
@Override
public void onAICompanionFeaturesChanged() {
    // Re-check available features
    List<AICompanionFeature> features = aiController.getAvailableFeatures();
}
```